A physics graduate student named Kwame opens a new terminal, starts Claude Code, and finds that the lab's plugin can't find its credential. After fixing that, he still gets rejected, and he notices the header holds only the raw token.

Both problems appear in the troubleshooting part of the MCP (Model Context Protocol) authentication reference in the plugin-dev toolkit, from anthropics/claude-plugins-official. For "token not found", check the environment variable and set it if it is empty:

```bash
# Check environment variable is set
echo $API_TOKEN

# If empty, set it
export API_TOKEN="your-token"
```

For a token in the wrong format, the Authorization header needs the `Bearer ` prefix:

```json
// Correct
"Authorization": "Bearer sk-abc123"

// Wrong
"Authorization": "sk-abc123"
```

Kwame exports the variable and adds the prefix to the header.